An intern at a small fund is setting up an agent to answer questions about annual reports. She wants written instructions that steer it toward structured data instead of scraping government web pages one at a time.

The `edgartools-sec-data` skill, stored at research-desk/skills/edgartools/SKILL.md in Anthropic's anthropics/cwc-workshops repository, is such a set of instructions. It explains how to pull data from EDGAR, the SEC's filing system, with the `edgartools` Python package: company lookup, filings, XBRL financial statements, and filing sections such as Item 1A risk factors. Its description says to use it whenever a task involves SEC filings, 10-K/10-Q data or company financials.

The skill treats `edgartools` as the Research Desk's standard way to read SEC data. The package is preinstalled in the desk's environment, and the agent is told to work in Python, through a script or `python -c`, rather than fetch sec.gov pages by hand.